A platform engineer at a logistics firm, Tomás, gets a question during a handover meeting: which workspaces are attached to the team's telemetry destination, and which one was attached most recently?

One request in the Claude API's beta organization endpoints answers both parts. The operation is called List Telemetry Destination Workspaces:

```
GET /v1/organizations/telemetry_destinations/{destination_id}/workspaces
```

Tomás replaces `{destination_id}` with the identifier of the telemetry destination he is asking about. The call lists the workspaces on that destination's workspace list, and it orders them newest entry first. The ordering settles the second half of the question, since the most recent entry appears at the top of the results. The path ends at `/workspaces` and takes no workspace identifier, because the request covers the destination's list and not one member of it.